A finance partner evaluating a process change wants one overall turnaround figure for vendor-caused defects and asks why the team reports two.

The supplier-caused flag contract in Anthropic's claude-for-manufacturing plugin splits the Chain 5 metric, time from escape to alternate-source RFQ (request for quote) issued, on purpose. It says the segmentation is "deliberate, not an accounting nicety." One segment covers detection and investigation, from `escape_detected_at` to `determination_made_at`; the other covers the sourcing handoff, from `determination_made_at` to `rfq_issued_at`. The contract illustrates the reason with a hypothetical: if the plugin cuts the handoff from two weeks to two days, that has to show up while the investigation still takes a week. In its words, "One blended figure would hide which half moved." The two-part report shows her which segment changed.